On her first day at a behavioral health network, a new case manager opened Claude Desktop on her issued laptop, signed in out of habit with the account she uses at home, and got "This account is not approved by your enterprise admin".

The laptop was prepared for Cowork (local mode) under the HIPAA configuration on Claude Enterprise, and it carries a Claude Desktop policy that the IT team deployed. One key in that policy, `forceLoginOrgUUID`, names an organization. The message means the member signed in with an account that isn't in the organization that `forceLoginOrgUUID` names.

When she reports it, the administrator's first question is which account she used. Her home account isn't in the named organization, so she needs to sign in with an account that is, in this case her work account.